**How work gets distributed in a Claude Code agent team**

A teammate that finishes its work can pick up the next task that is neither assigned nor blocked, without being told. This is called self-claiming, and the alternative is explicit assignment by the lead session. Both rely on tasks that the lead creates and that are tracked as pending, in progress, or completed. In Claude Code's experimental agent teams, switched on with `CLAUDE_CODE_EXPERIMENTAL_AGENT_TEAMS=1`, this tracking happens in the shared task list. It serves only agents that have the Task tools; messages take its place for agents that lack them.